**Reading an Access Log of Managed Agents Webhook Deliveries**

The rows below summarize POST requests that Anthropic sent to one endpoint subscribed to Claude Managed Agents webhooks. Events are labeled by their `webhook-id` header, and times are shown as clock times.

| Event | `webhook-timestamp` | Payload `created_at` | Outcome |
|---|---|---|---|
| A | 09:00:01 | 09:00:00 | failed |
| A | 09:00:20 | 09:00:00 | failed |
| B | 09:00:44 | 09:00:43 | `204` |
| A | 09:01:35 | 09:00:00 | failed |

*Three rows, one event.* The `webhook-id` header equals the top-level `event.id` and is identical on each attempt, while `webhook-timestamp` is stamped anew. Because an endpoint can receive an event more than once, the ID is what a handler uses to discard repeats.

*Two clocks.* Event A happened at 09:00:00, as `created_at` says. The header records only when each attempt was made. The SDK's `client.beta.webhooks.unwrap()` rejects payloads more than about five minutes old, and the fresh stamp is why a retry passes that check.

*No fourth row for A.* Three attempts per endpoint per event is the ceiling, spaced by jittered exponential backoff between 5 and 120 seconds. A is now dropped. It is not queued, and nothing signals the loss. Had its first response been one that triggers auto-disable, there would have been no retry at all.

*The endpoint is still enabled.* Three failures do not add up to a disabling, since the sustained-failure trigger measures how long failure has been continuous and ignores the count. B's `204` reset that window, as any single `2xx` does. Only an unbroken stretch produces `auto-disabled after sustained delivery failures`. The other two triggers, a `3xx` response and a non-public IP, act immediately.